A client that receives HTTP status 400 while changing a Claude Tag Bundle credential can look for a specific code in the response body. Nine codes are defined for that status: `bundle_attachment_not_supported`, `bundle_on_call`, `cmek_not_ruled_out`, `cmek_operation_unsupported`, `credential_auth_required`, `credential_host_not_allowed`, `credential_host_restricted`, `credential_limit_exceeded` and `credential_read_only`. The value is found at `error.details.error_code`. These codes come from the Claude API's beta Update Bundle Credential endpoint, where the general HTTP errors are possible too.